**I keep mixing up `trigger` and `keep` in Claude's tool result clearing. Can someone separate them for me?**

Think of `trigger` as "when" and `keep` as "how much survives." Both belong to the `clear_tool_uses_20250919` strategy in the Claude API's context editing beta (header `context-management-2025-06-27`). Clearing starts once the prompt exceeds the `trigger` threshold, which defaults to 100,000 input tokens. After clearing, `keep` determines how many recent tool use/result pairs remain, and its default is 3 tool uses. The API removes the oldest tool interactions first, so the survivors are the latest ones.

```python
{
    "type": "clear_tool_uses_20250919",
    "trigger": {"type": "input_tokens", "value": 30000},
    "keep": {"type": "tool_uses", "value": 3},
}
```

This Python entry starts clearing past 30,000 input tokens and preserves the three newest pairs.